**Q: Which regions does the initiating-coverage geography template use?**

Four: North America, Europe, Asia-Pacific and Rest of World. This template sits in Task 2 (financial modeling) of the initiating-coverage skill, part of the equity-research plugin in Anthropic's financial-services repository. North America is split into United States, Canada and Mexico, while Europe is split into UK, Germany, France and Other Europe. Asia-Pacific and Rest of World are marked "[Similar structure]" and name no countries. Each region closes with a regional total, its % of total and its year-over-year (YoY) growth %, and a total revenue row ends the table. The row labels for North America are:

```
North America
  United States
  Canada
  Mexico
  NA Total
  % of Total
  YoY Growth %
```